A graduate student in health administration is writing about automation in hospital back offices. She wants to know how a company lets AI do work in which one small slip changes what gets charged.

Cainex is the case to study. According to Anthropic's "The Claude Code guide for startups" (August 20, 2026), Cainex combines agents with deterministic checks to read medical records and generate codes that direct hospital billing. Turning records into such codes is medical coding, and at Cainex the agents are paired with checks rather than working alone.

Co-founder and CTO Uriah Israel gave the reason: "In medical coding, a wrong code isn't a typo. It's a billing and compliance event. That one fact governs how we build." The guide calls Cainex a particularly illustrative example under its rule "Trust, but verify," which says a process can't be automated without reliable monitoring and verification.